Talia, a freelance developer working on a client's managed laptop, installed a Claude Code plugin that should add extra behavior to her sessions. Nothing happens, and reinstalling it twice hasn't helped.

The plugin is a mod, which runs code inside Claude Code, and the client's managed settings may be refusing it. A user whose mod was refused or didn't load finds the reason in the debug log. Talia starts a session from her shell and reads that log:

```bash
claude --debug
```

There are refusal lines for the `allowManagedHooksOnly` and `disableAllHooks` settings, and one for `allowManagedModsOnly`, an option on the built-in guard, the policy mod loaded ahead of users' mods. The guard's line reads:

```text
refused by cc-plugin-sec-default: mods are limited to your organization's by policy (allowManagedModsOnly)
```

In that case an earlier line says the mod's hooks module `loaded`, so Talia keeps reading until she finds the refusal.